How many JWKS fetches in a row have failed since the last success, when the most recent successful fetch finished, and when the next one is due: these three questions about a federation issuer are answered by `consecutive_failures`, `last_fetched_at` and `next_poll_at`. The last of them holds null while polling is paused. All three are read-only and sit inside the `poll_status` attribute of `anthropic_federation_issuer` in the Anthropic Terraform provider.